Changes to Claude Enterprise model access settings also reach conversations already under way. If a model is disabled while a member is using it in an open conversation or session, that conversation falls back to the member's default model the next time they open it. A member who sends a message while the change is being made sees an error that the model isn't available and is prompted to switch. If a model's effort cap (the maximum computation per response) is lowered below the level a member has selected, their next message on that model uses the new maximum.